A slider in a real-estate listing tool lets brokers move an agent's spending limit up or down while it writes property descriptions. Dragging it down sometimes works and sometimes produces this 400 error:

```
budget.max_list_cost must be greater than the session's consumed list cost
```

The limit is a session budget on Claude Managed Agents (beta), and `max_list_cost` is the cap. A session update may set it above or below its current value. The condition concerns what the session has already consumed at public list rates, its list cost: the new cap must be strictly greater than that total, so an equal value fails too. A session capped at `"900"` ($9) that has consumed about $3 can be lowered to `"400"` ($4) but not to `"200"` ($2). The slider's lowest position should sit above the session's reported `usage.list_cost`.